Running a freshly created Claude Agent SDK agent takes a single shell command. A Python project starts with:

```bash
python main.py
```

A TypeScript project starts with either of these:

```bash
npm start
node --loader ts-node/esm index.ts
```

Claude is told to explain these run commands, along with how to set the user's API key, only after setup has finished and been verified. That instruction belongs to `/new-sdk-app`, the project-creation command of the Agent SDK Development Plugin (`agent-sdk-dev`) in the anthropics/claude-plugins-official repository.